To get a demo moving, a vineyard's inventory developer hard-coded "yes" to every request the agent made before acting. Harvest is approaching, the job will sometimes run with the cellar office empty, and the shortcut is still in place.

It has to go. In Claude Managed Agents (beta), a tool call can pause for approval, and allowing every paused call is never acceptable. The decision comes from a person or from a rule the developer writes, and when nobody is watching the run, the answer is deny. The C# SDK expresses the verdict as a confirmation event naming the paused call:

```csharp
var events = client.Beta.Sessions.Events;
Task Send(BetaManagedAgentsEventParams e) => events.Send(session.ID, new() { Events = [e] });
Task Confirm(string id, bool allowed) =>
    Send(new BetaManagedAgentsUserToolConfirmationEventParams { ToolUseID = id, Result = allowed ? "allow" : "deny" });
```

`ToolUseID` is the call's `ID`, and `Result` is `"allow"` or `"deny"`.